**Custom annotations and `nullable` in an output schema**

An event-ticketing dashboard marks its schema properties with `x-order` to sort table columns. Passed as the `response_format` schema to `claude-sonnet-5-6` through an official OpenAI SDK, it triggers a 400 error.

In the OpenAI SDK compatibility layer for the Claude API, a `response_format` schema cannot contain a keyword that is not part of JSON Schema, and a custom `x-order` is such a keyword. Only Claude 5.5 and earlier models are exempt from this rule. The developer should remove the custom keyword before sending the schema.

`nullable` is the exception. The layer accepts it on strings, numbers, booleans, arrays, and enums, so a nullable seat-number string can stay. It returns a 400 error in these places:

- on objects
- next to `anyOf`, `allOf`, or `$ref`
- inside `allOf`

A nullable venue object would therefore need restructuring.